**We already run an observability stack. Should I pipe Managed Agents sessions into it, or is there something built in?**

Both options exist, and they answer different questions. For Claude Managed Agents, which is in beta, the session viewer in the Claude Console lets you inspect what an agent did in a session with no code at all, though only Developers and Admins can open it. To learn what that work consumed, read the session's `usage` totals, named `Usage` in the C# and Go SDKs. If you want a session's turns, model requests, and tool uses to appear in the observability platform you already run, set up OpenTelemetry tracing.